Each morning a bakery wholesaler's app copies the order spreadsheet into the prompt as text, then asks Claude for totals per café and counts per product. The requests are large, and the totals sometimes fail to match the bookkeeper's.

When Claude has to compute over a table, the data belongs outside the prompt. On Claude Platform, upload the file with the Files API and let the model query it with code execution, so that the sums and counts come from code run against the file.

Anthropic compared both approaches on 25 aggregate questions over a 1,862-row public CSV, without prompt caching. Claude Sonnet 5 got 7 of 25 right with the table pasted in and all 25 with the file uploaded and code execution available, at about a twelfth of the cost.